A request to read `/memories/roadmap.txt` can arrive when no such file has been saved. In the memory tool of the Claude API, your own application executes file operations for Claude, so it has to report the miss. The recommended reply is `The path /memories/roadmap.txt does not exist. Please provide a valid path.`, and the same template covers a missing directory. Put that message in the `content` of the `tool_result` block and set `is_error` to `true`. This is the not-found response of the `view` command, and an application may word it differently if it needs to.